**We're running a blinded study and I'm trying to work out who can break the blind in an emergency. Who gets that job in Anthropic's clinical-trial-protocol skill?**

The medical monitor holds emergency unblinding authority in the skill's Section 10.5 guidance on key roles and study governance. The role is marked "if applicable", so not every protocol includes it. Where it exists, the medical monitor provides safety oversight, reviews serious adverse events (SAEs) and assesses their causality, makes dosing decisions, answers protocol questions and assists with safety reports. Evaluating stopping rules is a conditional duty: it falls to the medical monitor if the study has no data and safety monitoring board (DSMB).